**One space, three dimensions: model, effort and thinking in Claude latency work**

It is tempting to assume that a smaller Claude model is the faster choice and to tune effort afterwards. The assumption can fail: a larger model at lower effort can beat a smaller model at higher effort on both axes, and the opposite outcome is also possible. A measured latency search on the Claude API, which compares candidate changes on an eval of the workload, therefore treats model, effort and thinking as a single space. Each point in it, one model with one effort level and one thinking setting, is called a configuration.

The model dimension holds every current-generation model that the account can call, those above the model in use as well as those below. An older model enters only when the project runs one now or someone asks for it. The other two dimensions depend on the model: each is crossed with the effort levels it accepts and with the thinking settings it accepts, out of on, off and up-front thinking off. All remaining levers keep their baseline values, the baseline being the current setup.

Workloads that delegate to subagents add another axis. The subagents' model and effort are searched by the same method, and the cost limit per task is applied to the configuration as a whole.

One decision precedes the sweep. Caching is settled by timing a single representative request shape cold and then cached, repeatedly. If it is kept, it becomes part of the baseline that every configuration is compared with. A timing on one request shape shows seconds only, so caching still has to face the eval: when the search itself switched caching on, the first pass includes one baseline that runs without it.